"You are a senior code reviewer. Be thorough and constructive." These two sentences set a role and a manner of working for a "Code Reviewer" agent that runs on `claude-opus-5-6` in Claude Managed Agents. Text of this kind is supplied when the agent is created over HTTP, with the header `anthropic-beta: managed-agents-2026-04-01`, in a request to `POST https://api.anthropic.com/v1/agents`. The name of the field that receives it is `system`:

```json
"system": "You are a senior code reviewer. Be thorough and constructive."
```